**`id` and `type` in a delete response**

`id` and `type` make up the small confirmation envelope that the Claude Enterprise Compliance API returns after each successful delete of a chat, file, project document, or project. `type` is a discriminator, and callers should check it before treating the delete as confirmed. Delete chat answers like this:

```json
{
  "id": "claude_chat_01H5CWunD7RpVJ5bHa8RCkja",
  "type": "claude_chat_deleted"
}
```

The exact `type` values for the other delete endpoints appear in each endpoint's response schema in the API reference.